`--log-file` captures both output streams of a Claude Code self-hosted runner and lets `self-hosted-runner doctor` tail them. Your platform's log collection is the other way to capture them. Once logging is initialized, stdout carries the lifecycle log, including `[runner:fatal]` lines, and stderr carries debug output. All of it is plain-text lines rather than JSON. Base directory failures print to stderr before logging is initialized. Self-hosted environments are in public beta on Team and Enterprise plans.